**`m_isTranscribing`**

`m_isTranscribing` is the flag behind `IsTranscribing()` in the Windows Video SDK transcription example of the partner-built Zoom plugin (Anthropic's knowledge-work-plugins repository). A successful return from `startLiveTranscription()` leaves it unchanged. The flag turns true only when the status callback reports the start:

```cpp
case ZoomVideoSDKLiveTranscription_Status_Start:
    std::cout << "Transcription started" << std::endl;
    m_isTranscribing = true;
    break;
```

It goes back to false on `ZoomVideoSDKLiveTranscription_Status_Stop` or after a successful `stopLiveTranscription()`. The example also handles `ZoomVideoSDKLiveTranscription_Status_Connecting`, which only prints a message.